**Admin API key scope by place of creation**

Centralized Management left beta on December 8, 2026, and from then an Admin API key's reach depended on its origin.

| Key | Coverage |
|---|---|
| Created at admin.claude.com | All organizations of the parent organization |
| Newly created in claude.ai or the Claude Console | One organization |
| Already existing | Access unchanged |

Creating keys at admin.claude.com that span organizations required a parent organization that was enrolled in Centralized Management and included a Claude Enterprise organization.